Some Claude API integrations need Claude to use no more than one tool, which means parallel tool use has to be switched off. Since October 3, 2024, the request's `tool_choice` field has accepted an option that ensures this limit. The option is `disable_parallel_tool_use`, and the line to include within `tool_choice` is:

```
disable_parallel_tool_use: true
```